**Q: I work at a funding agency, and my director keeps asking what our grants have produced lately. Can Claude find preprints by who funded them?**

It can, using the `search_by_funder` tool of the bioRxiv connector, which links Claude to the bioRxiv and medRxiv preprint servers. The tool discovers research funded by a specific organization, such as NIH, NSF or the European Commission. It identifies the funder by the organization's ROR ID, so include that identifier in your request. Grant reviewers and funding officers use ROR-based searches to track grant-funded research output and to assess the productivity of research programs. The results are preprints, which have not been peer-reviewed, although the connector can also monitor which of them achieve peer-reviewed publication.